**Fetching a JPEG yourself and sending it inline**

A Python script can download a JPEG on its own and put the result inside a Claude Messages API request instead of passing a link. One line handles the download and the encoding, and the resulting string fills an image block in the user turn:

```python
import anthropic
import base64
import httpx2

image_url = "https://platform.claude.com/docs/images/vision-example.jpg"
image_data = base64.standard_b64encode(httpx2.get(image_url).content).decode("utf-8")

message = anthropic.Anthropic().messages.create(
    model="claude-opus-5-6",
    max_tokens=1024,
    messages=[{"role": "user", "content": [
        {"type": "image", "source": {"type": "base64", "media_type": "image/jpeg", "data": image_data}},
        {"type": "text", "text": "What is in the above image?"},
    ]}],
)
```

This delivery method is the `base64` source type, and `media_type` states the format as `image/jpeg`.